**Matching course records to people safely**

Farah is joining Claude Academy progress to her university department's staff directory. Her draft script reads an email address straight from every record with no checks.

In the Claude API's List Academy Enrollments response (`GET /v1/organizations/academy/enrollments`), the `actor` field of a `BetaAcademyEnrollment` says which member the enrollment belongs to. The documented form is a `BetaAcademyEnrollmentUserActor` object, such as:

```json
{
  "email_address": "user@example.com",
  "type": "user_actor",
  "user_id": "user_01WxYzAbCdEfGhJkMnPqRsTu"
}
```

Other actor types can be added, so a client should look at `type` before it reads any other field. Farah changes the script to read `email_address` and `user_id` only when `type` is `user_actor`, and to set other records aside.

The endpoint is offered to Claude Enterprise organizations only, and is unavailable to Claude Platform (Claude Console) organizations or where HIPAA readiness is enabled.